**Q: Right now my Claude code in C# just does `catch (Exception)`, which feels sloppy. Does the SDK give me anything more specific?**

It does. The Anthropic C# SDK defines its API error types in the `Anthropic.Exceptions` namespace. Among them are `AnthropicRateLimitException`, `Anthropic5xxException` and `AnthropicApiException`, and the namespace contains others too.

```csharp
using Anthropic.Exceptions;

try
{
    // call through client.Messages.* here
}
catch (AnthropicRateLimitException) { /* rate limit handling */ }
catch (Anthropic5xxException) { /* 5xx handling */ }
catch (AnthropicApiException) { /* other API error handling */ }
```

The import is separate from `using Anthropic;`, which supplies `AnthropicClient` and the top-level options, so add the `Anthropic.Exceptions` line to each file that names these classes.